# Worked example: following a policy proposal through OpenShell 0.1.2

In the openshell-policy reference (anthropics/claude-quickstarts), an agent in an NVIDIA OpenShell sandbox can file a policy proposal, and `openshell-prover` checks policies against a boundary, the signed file that states the most network access a kind of agent may hold. The project found that a proposal failed at two points on OpenShell 0.1.2 with the docker driver.

**Step 1: the agent looks for instructions.** The policy advisor guide should sit at `/etc/openshell/skills/policy_advisor.md`. In a sandbox built from a non-root image (user 1000), it was absent from the workload container and from the supervisor container. `install_static_skills()` writes under `/` of whichever process runs it, and the workload, running non-root with no capabilities, could not create `/etc/openshell`. No error was logged. Agents told to read the guide did find `policy.local`, but they would not guess its API and filed no proposals. The repository's fix is to copy 0.1.2's guide into the sandbox image from `sandbox/openshell-skills/`.

**Step 2: the proposal is proved.** The project called `GetDraftPolicy` for a sandbox with a pending proposal, converted its `candidate_effective_policy` to YAML, and ran `openshell-prover check` against a boundary. Each endpoint in the gateway's policies, the proposed rule included, held two fields:

```yaml
port: 443
ports: [443]
```

The prover answered `unsupported`, with `candidate policy rule '<name>' has no unambiguous host and port`, so no proposal could be proved. To get past this, `src/agentpolicy/convert.py` emits one form only and refuses any rule whose two fields disagree. The project's expected upstream fix is for the gateway to emit a single form, or for the prover to accept a `port` equal to the single element of `ports`.